The Zoom Meeting SDK for Windows is a native C++ SDK whose job is to embed Zoom meetings into Windows desktop applications. As described by the `zoom-meeting-sdk-windows` skill in the partner-built Zoom plugin for Claude, it supports three things: a custom UI architecture with raw video and audio data, headless bots that join meetings without a UI, and deep integration with meeting features.